**Putting ultrareview findings on a GitHub pull request**

By default, a non-interactive ultrareview run in Claude Code doesn't post to the pull request, because `--no-post` is the default for `claude ultrareview`. A user reviewing a `github.com` pull request target who wants the finished findings on the PR can have them added as a single plain comment under their own GitHub account. That happens when `--post` is passed. Neither `--post` nor `--no-post` is available before Claude Code v2.1.227.